**Q: Auth prerequisites for Zoom webhooks vs WebSockets vs Meeting SDK?**

Each has its own, as listed in the "Retrieve Meeting Details and Subscribe to Events" guide from the partner-built Zoom plugin for Claude.

Webhooks, which are events delivered to your server over HTTP, require an event subscription in the app config. WebSockets, which deliver server-side events without an exposed endpoint, require an event subscription too, and they add Server-to-Server OAuth. The Meeting SDK, which produces client-side events for a joined meeting, is authorized differently: it requires an SDK Key/Secret plus signature generation.